**When to skip tool-result clearing**

Tool-result clearing on the Claude API (edit type `clear_tool_uses_20250919`, used with betas enabled) drops old, re-fetchable tool outputs from the context while keeping the record that each call happened. It is the wrong choice when the agent genuinely needs to see past tool results in full. Cross-document analysis is one example: an agent comparing passages side by side cannot re-fetch its way back to a cleared result fast enough, and clearing would force it into redundant reads.